Before halting the fact-checking agent in a trivia-game studio's pipeline, a developer asks what else would break. The quiz-building agent is a coordinator, an agent that lists other agents as subagents, and the fact-checker is on its list. She assumes the coordinator will simply carry on without it.

On a self-hosted Claude Managed Agents server, that assumption is wrong. While the fact-checker is paused, new sessions of any coordinator that lists it as a subagent are refused with a `400` error whose `error.details.error_code` is `agent_paused`, the same error that the paused agent's own new sessions get. No new quiz-building sessions will start during the pause, even though the coordinator itself was never paused.

The pause also ends the sandboxes of coordinators' sessions where the fact-checker is running a command, so she warns the team first.